**The payroll-prep "Gotchas" file**

The payroll-prep skill in Anthropic's Small Business plugin, published in the GitHub repository `anthropics/knowledge-work-plugins`, includes a reference file titled "Gotchas" at `small-business/skills/payroll-prep/reference/gotchas.md`. It catalogs the mistakes that shortchange a person or double-pay a pay period, and for each one it gives a reason it matters, a bad example and a good example. The file opens by saying that payroll errors are not accounting errors, because "they land in someone's bank account on Friday."